**Finding out why a scheduled run produced nothing**

When a Claude Code cloud scheduled task seems to have done no work, you can get an explanation from the terminal. Claude can inspect a run's log, report tool errors, permission denials and the final result, and show recent runs with their statuses and web links. To get this, put your question in ordinary words after the `/schedule` command:

```
/schedule why did my nightly review do nothing this morning?
```

This requires Claude Code v2.1.227 or later. Cloud scheduled tasks, previously named routines, are in research preview.